**`error.type` on Claude tool spans**

`error.type` is set on an OpenTelemetry tool span from the Claude API or the Anthropic SDK when the tool use failed. Its value is `tool_error` if the tool's code raises an error or the tool returns an error result. Spans emitted by the API have more specific cases:

- **Messages API server tool with an error result:** the result's `error_code`, for example `max_uses_exceeded`.
- **Managed Agents, failed MCP server connection:** `mcp_authentication_failed_error` when authentication failed, otherwise `mcp_connection_failed_error`.
- **Request failed during the tool use:** the request's error type.